The QuickDesign skill states that the cost of Seedance 2.0 video is linear per second, at about 40 credits per second for 1080p reference-to-video (R2V) generation. It describes the following figures as validated empirically:

| Duration | Cost (credits) |
|---|---|
| 4-5s | 160-200 |
| 8s | 320 |
| 11s | 440 |
| 12s | 480 |
| 13s | 520 |
| 14s | 560 |
| 15s | 600 |

The skill is distributed in the quickdesign plugin of the anthropics/claude-plugins-community GitHub repository.